User ID 0 in the Zoom Windows Meeting SDK often means "self", according to the architecture guide in the Zoom plugin, a partner-built plugin in Anthropic's knowledge-work-plugins repository. The guide says "often", so it does not claim this for every method. Its example uses `MuteAudio()` on the audio controller: passing 0 mutes oneself, and passing a user's ID mutes that specific user.

```cpp
audioCtrl->MuteAudio(0, true);      // Mute self
audioCtrl->MuteAudio(userId, true); // Mute specific user
```